A production supervisor is about to show a new teammate the plant's setup page on her laptop. She remembers giving the hourly labor figure last week and hesitates: will the number be sitting there?

With the Claude for Manufacturing plugin it should not be. The plugin's audience rule bars commercial rate values, such as labor and burden rates, from six places: a customer-facing artifact, the readable setup summary, the config profile page, the gaps list, sample data, and logs. The setup summary and the config profile page show each rate's state, who gave it and the date, never the value. A line there reads like this:

*"labor rate: confirmed, given by Pat Doyle on 2026-10-02"*

Her teammate can see that the rate exists and who supplied it, without seeing the figure.